`server.trustedCA.configMapName` is the value to check first when self-hosted Claude Managed Agents on Kubernetes must trust a private certificate authority. When it's set, add your certificate to the `ca.pem` in that ConfigMap, because other connections can use it. When it's unset, create a ConfigMap and set the value to `cma-trusted-ca`:

```bash
kubectl -n cma-server create configmap cma-trusted-ca --from-file=ca.pem
```

Either path ends with a restart of the server.